**Q: My understanding is that Anthropic's discernment-nudge skill draws on the AI Fluency framework and tries to show good habits by example rather than teach them. Is that accurate?**

Yes. The skill, published in the anthropics/skills GitHub repository, says its goal is to model three discernment habits from the AI Fluency framework, "not to lecture about them." It does so through the short follow-up questions Claude adds after certain answers. The first habit is checking facts: which specific claims in the answer would be worth verifying, and against what? The second is questioning reasoning: where did the logic take a step the user might want to see justified? The third is noticing missing context: what did the answer have to assume because the user didn't say?